A manufacturer of warehouse robots is a Claude Enterprise organization, and its firmware engineers use Claude Code as claude.ai users. An internal tools developer plans to fetch their activity with an Admin API key and plot it on the engineering portal.

Both the API and the key in that plan need to change. For Claude Enterprise organizations, Claude Code activity of claude.ai users is reported by the Claude Enterprise Analytics API. That API uses an Analytics API key instead of an Admin API key.

The similarly named Claude Code Analytics API, at `/v1/organizations/usage_report/claude_code`, is part of the Admin API, and its records cover only usage authenticated against a Claude Console organization. For the firmware engineers' claude.ai activity, the developer should build the portal against the Claude Enterprise Analytics API and authenticate with an Analytics API key.